A trade association runs crowded member meetings through its own Windows app. Its developer wants to point latecomers to a broadcast when the room is full and keep the displayed title current. She also wants to know when activity is paused or the AI assistant is toggled.

Four methods of `IMeetingServiceEvent` in the Zoom Meeting SDK cover these events, according to the Virtual Method Implementation Guide in the partner-built Zoom plugin from Anthropic's knowledge-work-plugins repository:

```cpp
void onSuspendParticipantsActivities() override;
void onAICompanionActiveChangeNotice(bool bActive) override;
void onMeetingTopicChanged(const zchar_t* sTopic) override;
void onMeetingFullToWatchLiveStream(const zchar_t* sLiveStreamUrl) override;
```

`onSuspendParticipantsActivities` fires when participants' activities are suspended. `onAICompanionActiveChangeNotice` fires when AI Companion status changes. `onMeetingTopicChanged` fires when the meeting topic changes. `onMeetingFullToWatchLiveStream` fires when the meeting is at capacity, and it provides a livestream URL. All four are required, though any that she does not need can be an empty stub.